**If I set PR Steward to Off, can it never run on my pull requests again?**

*I assumed Off meant fully disabled, so I can't see how it differs from Only when tagged.*

**Off** doesn't block PR Steward completely. PR Steward is the agent that fixes checks and addresses review feedback on GitHub pull requests you open, and both options, found under **PR Steward** in **Settings > Code** on claude.ai, allow a start on request. The difference is who can make that request.

With **Off**, only you can start it, by adding the `claude-pr-steward-watching` label or commenting `@claude steward` yourself.

With **Only when tagged**, either you or a teammate with write access can start it, using that same label or that same comment.